**Q: Can Claude Code hand a file from my laptop to a connector, or pull one down from it? Where would a download land?**

Both directions were added in Claude Code 2.1.354 (December 21, 2026). Claude can send local files to connectors that support it, and it asks you before the first file goes to each connector. Claude Code can also save files that connectors offer. Those land in `connector-downloads` under `~/.claude/projects`.

Sending and saving work in the terminal, VS Code and the desktop app. Neither works with `-p`, so a `claude -p` script can't use them. On Team and Enterprise plans, an owner has to turn on File transfers first, which is the thing to check if nothing happens on a work account.